To pass Zoom's webhook URL validation, a server returns status 200 with two JSON fields: the `plainToken` that Zoom sent and an `encryptedToken`. The second is the hex HMAC-SHA256 digest of the first, keyed by the webhook secret token. In Node.js it is `crypto.createHmac('sha256', WEBHOOK_SECRET_TOKEN).update(plainToken).digest('hex')`. A sample response looks like this:

```json
{
  "plainToken": "qgg8vlvZRS6UYooatFL8Aw",
  "encryptedToken": "23a89b634c017e5364a1c8d9c8ea909b60dd5599e2bb04bb1558d9c3a121faa5"
}
```

The procedure is called CRC (Challenge-Response Check) validation, and the Zoom plugin in Anthropic's knowledge-work-plugins repository implements it as `handleCRC`.